Claude for Microsoft 365, an Office add-in in early access in Claude for Government, has software and network prerequisites to confirm before deployment. Office must be one of the builds listed as supported for Excel, Word, and PowerPoint. Office on every device must reach the agency's Claude for Government host over HTTPS (port 443). Users also need the Microsoft 365 Apps versions and Exchange Online mailboxes listed in Microsoft's requirements for Centralized Deployment.